Sign-in to Tomasz's invoicing MCP server fails for colleagues on Claude Code. His authorization server's logs show that it rejects the callback address, because the port number differs between attempts and his check demands an exact string match.

The cause is that Claude Code is a native OAuth client. Native apps bind an ephemeral port at runtime, so the `redirect_uri` that Claude Code sends carries a port that his server can't know in advance.

His `/authorize` endpoint checks the requested `redirect_uri` against the `redirect_uris` in Claude's Client ID Metadata Document (CIMD), the registration document fetched from the HTTPS URL that serves as the `client_id`. That check stays exact for non-loopback addresses. For loopback IP values such as `http://127.0.0.1/…` and `http://[::1]/…`, Tomasz should compare with the port ignored, per RFC 8252 section 7.3. The same port-agnostic match also applies to `http://localhost/…`.